The Messages API's automatic caching feature arrived on Claude Platform on February 19, 2026. A developer turned it on by adding a single `cache_control` field to the request body. From there the system chose the cache point itself: it cached the last cacheable block of the request and moved the cache point forward as the conversation grew. No manual breakpoint management was required. At launch the feature was available on the Claude API and Microsoft Foundry.